While wiring up Claude account login for a bike-rental service, a developer saw two signature algorithms in the discovery document and copied both into the JWT verifier's allow list. The service should be stricter than that.

For signing in with Claude (a Beta Service), the discovery document at `https://identity.anthropic.com/users/.well-known/openid-configuration` lists `ES256` and `RS256` under `id_token_signing_alg_values_supported`. A given app uses just one of them. Its ID tokens, the signed JWTs that identify the person, are signed with ES256 unless the app has been switched to RS256 in the Claude Console.

The rental service has never changed that setting, so its verifier should accept ES256 only. If the team later moves to RS256, the verifier may allow both while the switch is under way, and afterward it should accept RS256 alone.